Developers who want Claude to discover tools on demand have two places where the lookup can run. One is their own application, through a custom client-side tool search that they implement themselves. The other is Anthropic's side, where the Claude API executes the search for them. That second, server-side option is the tool search tool, which Anthropic operates and which works with Claude 4.5 and later models.